**Update Organization Webhook Endpoint (Claude API, beta)**

Update Organization Webhook Endpoint is the Claude API operation that modifies an existing webhook endpoint owned by an organization. It is called as follows:

```
POST /v1/organizations/webhooks/{webhook_endpoint_id}
```

The update is partial: only the fields present in the request body are changed. The operation is in beta and needs the header `anthropic-beta: webhooks-2026-10-07`. It returns `404` until Anthropic has turned organization webhook endpoints on for the organization, and organizations with HIPAA readiness enabled cannot use it.